Twelve real cases, with ground truth recorded by a certified Maestro Mayor carpenter, formed the basis of an auditable 9-dimension eval that its author, the carpenter's son, called the most important thing he did in Anthropic's Built with Opus 4.7 Claude Code hackathon. "That eval, not my intuition, told me what was working and what wasn't. If I did another hackathon, the eval would be the first commit," he said. The speaker was Benjamin Torralbo, and the eval measured his home repair diagnostics app, MaestrIA.